Priya leads marketing at a company that sells software to other businesses. Most of her buyers read LinkedIn, and she wonders whether Claude can be hooked up to a tool built for planning and measuring posts there.

The Claude marketplace lists a connector called Ordinal. Its one-line summary reads "Create, schedule, and measure LinkedIn content for B2B teams," where B2B means business-to-business. The listing describes Ordinal as "the LinkedIn-first social media platform for B2B teams"; that wording is the listing's own description of the product.

For Priya, the three verbs in the summary map to her work: writing posts, putting them on a schedule, and checking how they performed. To connect it, she uses the "Add to Claude" link on the Ordinal listing.